**Link and rename upkeep in the Zoom plugin's maintenance checklist**

The Zoom plugin's maintenance checklist, used before merges in `partner-built/zoom-plugin` of anthropics/knowledge-work-plugins, includes four items on keeping docs connected and current. After docs are moved or renamed, cross-links from the relevant parent `SKILL.md` files are updated. After any refactor or version update, dead links and stale product claims are removed. Every new markdown file must be reachable from at least one parent navigation file. Deprecations and renames are tracked explicitly so that future updates remain migration-safe.